Priya maintains a build repository where every shell command Claude Code runs should stay isolated, apart from one deployment script that cannot work under isolation. She also wants Claude Code to stop outright if the isolation turns out to be broken on a teammate's laptop.

Two Claude Code sandbox settings cover this. The sandbox isolates Bash commands from the filesystem and network on macOS, Linux and WSL2. Priya names her script's command in `sandbox.excludedCommands`, which holds the commands Claude Code can run outside the sandbox. She then adds `sandbox.failIfUnavailable`, which makes Claude Code refuse to start when the sandbox fails its startup check. That refusal has one exception: it does not apply in an Anthropic-hosted environment.

Either key works in any settings file: user (`~/.claude/settings.json`), project (`.claude/settings.json`), local (`.claude/settings.local.json`) or the managed settings an organization deploys.